An engineer uses Claude Desktop SSH remote sessions on one Linux host from both a new laptop and an older desktop. After the administrator set a time limit for disconnected sessions in `/etc/claude-desktop-ssh/settings.json`, she searched each `~/.claude/remote/run/*/remote-server.log` for `claude-desktop-ssh/settings.json`. One log confirmed the limit, and the other had no line about the file at all.

A missing line means that this remote server comes from a Claude Desktop version earlier than 6.6395.0 and ignores the file. The limit requires 6.6395.0 or later on each device that connects, so the device behind that log needs an update.

Updating the app doesn't remove the old server immediately. After the device updates, the old server keeps running until Claude Desktop replaces it at a later connection, or until someone ends it on the host.